**How do I make Claude Opus 4.8 apply a rule everywhere and not only to the first item?**

Spell out the scope in the prompt. Claude Opus 4.8 interprets instructions literally, particularly at lower levels of the effort parameter (the setting that trades capability for speed and cost), and it won't silently carry a rule over from one item to the next. A single sentence naming the coverage handles this:

```text
Apply this formatting to every section, not just the first one.
```

Adapt the wording to whatever you are working on: every file, every function, or every row of a table. Any time you want broad application from Claude Opus 4.8, name the full set of things the instruction covers.